A plumber named Declan keeps his books in MYOB and asks why his month-end close needs a bank statement when the accounting system is already connected. His sister manages a larger distribution firm on NetSuite and wants to know what her system would contribute.

Both answers come from the month-end-prep skill in Anthropic's Small Business plugin. According to the skill's reference, MYOB supplies the P&L (profit and loss), AR and AP balances (accounts receivable and payable) and sales totals. It provides no bank balances, so the bank side of the close comes from a statement upload. Declan has to upload his statement for that reason.

NetSuite supplies the P&L and the register through reports and SuiteQL. The skill describes NetSuite as common at the larger end of the small-business segment.